**Q: We have two Microsoft Entra tenants that both need Claude API access through Workload Identity Federation. Can they share one issuer record, and what do we put under `jwks`?**

They can't share one. Each Microsoft Entra tenant that you federate needs its own federation issuer record at Anthropic, so you will register two. The issuer URL is tenant-specific: for v2.0 tokens it is `https://login.microsoftonline.com/<TENANT_ID>/v2.0`.

For `jwks`, use discovery mode on both records:

```json
"jwks": { "type": "discovery" }
```

Discovery is the right mode because Entra publishes an OpenID Connect (OIDC) discovery document at the tenant-specific issuer URL. You can enter these values in the Claude Console's **Connect workload** wizard or send them to the Admin API.